`skillCreationEnabled` is a boolean key of Claude Desktop on 3P (third-party mode), available since version 1.25927.0. It lets users create and upload their own skills, and it lets Claude save skills. Its reach is limited: skill files added outside the app are not blocked, and skills already on the device stay usable. Plugins from the organization and bundled skills are not affected. Turning off bundled skills takes a different key, `disableBundledSkills`.